**Q: How can I tell whether people are actually opening Claude Code, and whether they keep the edits it proposes?**

Claude Code's telemetry has a metric for each question, as listed in the Claude Code ROI guide in the anthropics/claude-code-monitoring-guide repository. For adoption, `claude_code.session.count` records the number of CLI (command-line interface) sessions started, which lets you track overall tool adoption and usage frequency. For edits, `claude_code.code_edit_tool.decision` records code editing tool permission decisions, which lets you monitor how often developers accept or reject suggested changes. The guide groups both under additional available metrics, separate from its core productivity metrics for pull requests, commits and lines of code.